A customer-survey interviewer has two clients. The kiosk sends each answer as plain text, while the mobile app wraps it in a one-item list of blocks and trims stray spaces and newlines from the ends. A respondent may begin on one and finish on the other, and the developer is planning a normalization layer so that Claude's reasoning survives.

These particular differences need no layer. Preserved thinking on the Claude API validates replayed `thinking` blocks with a prefix check on the earlier conversation, and that check treats the following as equivalent:

- string content and a single text block holding the same text;
- a text block with or without leading or trailing whitespace;
- a message with or without whitespace-only text blocks.

The allowance is for whitespace at the edges of a text block and for the same wording, so the clients should leave the text itself alone.